The self-managed cluster behind an escape-room company's hint generator already publishes its token issuer and signing keys on the open internet. The developer would rather not paste keys into a form and track them afterward. When registering the federation issuer for Claude API Workload Identity Federation (WIF), a publicly reachable issuer calls for discovery mode:

```json
"jwks": {"type": "discovery"}
```

One condition applies. Anthropic needs a way to validate token signatures, so without pasted keys the issuer's JWKS endpoint, which serves the key set, has to be reachable from the public internet over HTTPS on port 443. A cluster that fails this test, for example one using `https://kubernetes.default.svc.cluster.local`, registers its keys in `inline` mode instead and must then update them whenever the cluster rotates its service account signing key.